A partner designing the interface for an agent that runs on Claude Managed Agents (in beta) might consider a startup banner or styling that imitates Claude Code. That design would break Anthropic's branding guidelines for partners. Two visual things are prohibited by name: ASCII art that carries Claude Code branding, and visual elements that mimic Claude Code.